**How long an invited person has to join a Claude Console organization**

Three weeks is the window for accepting an emailed invite to a Claude Console organization. An Admin who invites a colleague just before that colleague leaves for a month should take the limit into account, because the time to accept would run out during the absence. The three-week period is the expiration rule for Console invitations, and acceptance happens through the email that the new member receives.